**`url_sources.server_tool_results`**

`server_tool_results` is a field of `url_sources` in the web_fetch tool config of a Claude Managed Agents agent. It selects which results from the built-in web_search and web_fetch tools contribute URLs that may be fetched. The accepted values are "all", which is the default, "none", or a list of type `only` or `except`. Any name placed in such a list must be either "web_search" or "web_fetch". The Create Agent endpoint that accepts it is in beta and requires the header value `managed-agents-2026-04-01`.

```json
{
  "name": "web_fetch",
  "url_sources": {"server_tool_results": "none"}
}
```